**Answering "what did we get for it?"**

The finance director asks Devon, who administers Claude Enterprise for a retail chain, what the merchandising team actually produced with last quarter's spending. Devon's Analytics page shows how much each team spent, but that number alone doesn't answer the question.

Smart reports do. Devon scopes a report to the merchandising team, a date range, and the products he wants included. Claude then reviews a sample of transcripts and breaks down spend by workstream and by output type. Two details belong in his summary to finance: the breakdown rests on a sample of transcripts, and the spend is shown at list price.

When the director suggests using the report to rank individual buyers, Devon declines. Smart reports are designed for understanding adoption and planning investment, not for evaluating individual performance.